"We never typed a URL anywhere, so where do these requests go?" asks a tester on a pottery-studio booking app whose C# code has Claude write class descriptions. She also wants to point a test machine at a different address without asking for a rebuild.

The Anthropic C# SDK's client, `AnthropicClient`, has a built-in base URL. When nothing overrides it, requests go to `"https://api.anthropic.com"`. That explains why the app reaches the Claude API with no address in its code.

Two settings replace the default. In code, the property is `BaseUrl`. Outside the code, the matching environment variable is `ANTHROPIC_BASE_URL`. For her test machine the variable fits best: she sets `ANTHROPIC_BASE_URL` to the other address, and a client created like this takes it from the environment:

```csharp
using Anthropic;

AnthropicClient client = new();
```